# Case study: one Ruby assistant, two deployments, one refused request

A team builds a writing assistant on Claude Fable 5.2 (`claude-fable-5-2`) with the Anthropic Ruby SDK. During testing, one conversation ends without an answer. The developer inspects the message and finds `stop_reason` equal to `:refusal`, which means structured details are included:

```ruby
if message.stop_reason == :refusal && message.stop_details
  puts message.stop_details.category
  puts message.stop_details.explanation
end
```

No second model was tried, and that is the expected result. Refusal fallbacks, which hand a refused request to another model, are opt-in. The recommendation for fresh Claude Fable 5.2 code is to include the server-side `fallbacks` parameter from the start.

**First deployment: server-side support is available.** The team calls `client.beta.messages.create`, sends the beta header `server-side-fallback-2026-07-01`, and passes `fallbacks: [{model: "claude-opus-4-8"}]`.

**Second deployment: the provider has no server-side fallbacks.** The SDK can perform the retry itself, and three things change. The `fallbacks` argument is removed. The client is created with this argument, where `provider_model_id` is that provider's own ID for the fallback model:

```ruby
middleware: [Anthropic::BetaRefusalFallbackMiddleware.new([{model: provider_model_id}])]
```

Finally, every conversation gets a single state object, which accompanies each `client.beta.messages` call in that conversation:

```ruby
state = Anthropic::BetaFallbackState.new

client.beta.messages.create(
  model: primary_model_id,
  max_tokens: 16000,
  messages: history,
  request_options: {fallback_state: state}
)
```

When the user opens a new conversation, the assistant builds a new `Anthropic::BetaFallbackState` for it. Later turns of an existing conversation reuse the state that was created at its start.